`--capacity <n>` caps how many sessions one Claude Code self-hosted runner handles at the same time. The default is `1`, and the flag has no environment variable counterpart. All of the sessions on the runner belong to the same locked owner. Set an identical capacity on every runner in the environment.

```bash
claude self-hosted-runner --environment-secret-file <path> --capacity 1
```

The runner is the process that executes Claude Code cloud sessions on your hosts in a self-hosted environment, which is in public beta on Team and Enterprise plans.